Recommendations, use cases and problem statements, reached by rough consensus and binding on no one, are the output of a Model Context Protocol (MCP) Interest Group. Such a group mostly runs with three tiers: Observers, Participants and Facilitators. When its work calls for formal decision-making, it has the option of adding the WG Member tier, after which the decision process of Working Groups is available for internal matters. SEP-2149, a process proposal created 2025-01-15 with Final status, sets out this arrangement.